micro1, a recruiting company that conducts AI-powered technical interviews, selected Claude after evaluating multiple AI models. According to Anthropic's case study, the company cited three factors for its choice. The first was Claude's superior understanding of technical concepts, the second was a straightforward implementation process, and the third was an ethical foundation that aligned with micro1's own values.